# Decision guide: reading `purview_sensitivity_labels` in the Claude Compliance API

The Get file metadata endpoint, `GET /v1/compliance/apps/chats/files/{claude_file_id}`, returns a field named `purview_sensitivity_labels`. It reports the Microsoft Purview sensitivity labels on a file as of the time the file was uploaded. The value takes one of five forms: Found, NotApplicable, Unreadable, NotChecked or null. A non-null value has a `type`, and a `found` result comes with a `labels` list.

| What the field shows | What can be concluded |
|---|---|
| `type` is `found` and `labels` has entries | The file had those labels at upload |
| `type` is `found` and `labels` is empty | The file had no label |
| NotApplicable, Unreadable or NotChecked | It cannot be concluded that the file had no label |
| An unrecognized `type` | The answer is not known |
| null | No answer is available |

**To find labeled files,** examine the entries of `labels`. Matching on `type` alone is a mistake, because `found` by itself does not mean that the file had a label.

**To find unlabeled files,** accept one combination only, which is `found` with an empty `labels`. No other value carries that meaning.

**When a `type` is unfamiliar,** handle it as an unknown answer. It belongs with neither the labeled nor the unlabeled files.

**When deciding how far to trust a label,** consider where it comes from. The values are read from unsigned text inside the file. That makes them suitable for raising an alert, but they are not proof of how the file is classified.